An engineering director oversees a quiet internal tool, a payments library and a busy monorepo. He wants Claude's pull request checks to run at different moments in each and to see what each repository tends to cost.

Code Review for Claude Code (Team and Enterprise plans, not with zero data retention enabled) sets its trigger per repository. After setup, the Code Review section lists repositories in a table, and each gets one of three options in the Review Behavior dropdown. "Once after PR creation" runs a review once when a pull request is opened or marked ready for review. "After every push" runs on each push to the PR branch. "Manual" waits until someone comments "@claude review." The same table shows the average cost per review for each repository, based on recent activity.